**Decision guide: cost and reuse choices for agents on the Anthropic API (May 22, 2025 terms)**

Three questions help in planning an agent around the beta features that Anthropic announced on May 22, 2025.

**How long should a prompt stay cached?** Prompt caching on the Anthropic API has a time to live (TTL), and developers can choose between two values. The standard TTL is 5 minutes. The extended TTL is 1 hour, twelve times as long, and it comes at an additional cost. Anthropic said the longer option lets customers give Claude extensive background knowledge and examples while cutting costs by up to 90% and latency by up to 85% for long prompts. The company pointed to long-running agents as the case that this makes practical: those that handle multi-step workflows, analyze complex documents or coordinate with other systems.

**Will the same documents be needed again?** If so, the Files API removes the need to manage uploads in each request. A document is uploaded one time and then referenced repeatedly across conversations. Anthropic singles out applications that work with large document sets, naming knowledge bases, technical documentation and datasets.

**How many hours of code execution will be used each day?** The code execution tool runs Python code in a sandboxed environment. At announcement, an organization got 50 free hours of usage per day and paid $0.05 per hour per container for anything further. At that rate, one container running for 10 hours after the free allowance was used up would cost $0.50.